A debate-practice app shows Claude's counterarguments word by word. Now and then a reply halts mid-paragraph, and the developer's code treats every early ending as a dropped connection and resends the same request.

The app uses message streaming in the Messages API, which delivers a response incrementally, as server-sent events, while it is being generated. Some of those early endings are streaming refusals on Claude Platform: streaming classifiers stopped the response for a possible policy violation. Such a response ends with this value:

```json
"stop_reason": "refusal"
```

The fix is to read `stop_reason` when the stream finishes. A value of `"refusal"` means that classifiers halted the output, so the app can tell the debater that the reply was stopped instead of blaming the network.